**Two controls for skills that arrive with servers**

Some of the MCP servers at Naledi's fintech company supply skills as well as tools. As the tooling administrator, she wants one decision for the whole organization about whether Claude Code uses those skills. Her servers are a mix of ones that developers added and claude.ai connectors.

She needs two controls. The Boolean setting `disableDirectMcpSkills`, which works in managed settings only, turns skills from MCP servers on or off for every server except claude.ai connectors:

```json
{
  "disableDirectMcpSkills": true
}
```

Connectors are handled elsewhere. An Owner uses the **Skills over MCP** switch in **Organization settings > Connectors** at https://claude.ai/admin-settings/connectors, so Naledi asks the organization's Owner to set it.

Skills from MCP servers require Claude Code v2.1.331 or later, or v2.1.347 or later for connectors.